**Version compatibility of Claude Code Action v0.x and v1.0**

The Claude Code Action migration guide makes three statements about compatibility between versions. First, v0.x workflows will continue to work, but with deprecation warnings. Second, v1.0 is the recommended version for all new workflows. Third, future versions may remove the deprecated inputs entirely. Those deprecated inputs include `mode`, `direct_prompt`, `override_prompt`, `claude_env`, `mcp_config` and `timeout_minutes`, each of which has a v1.0 replacement or is detected automatically.